**Q: I'm new to this. I found a remote server in the MCP Registry called something like `io.github.my-username/weather`. Does that name mean the GitHub user also owns the website the server runs on?**

It doesn't prove that. With GitHub authentication, a server named `io.github.my-username/weather` proves one thing to the MCP Registry: the publisher controls the `my-username` GitHub account. It is no proof of control over the domain that serves the remote URL, meaning the endpoint listed under `remotes` in `server.json`.

The reason is that the Registry, which is currently in preview, verifies only the namespace in the server name at publish time. It does not verify control of the remote URL under any authentication method.